A production planner at a furniture plant asks Claude which deliveries exist for a customer order entered yesterday. The plant runs Infor M3, an ERP system, and the lookup returns an error message. She wonders whether the connection is broken or whether nothing has shipped.

The Claude for Manufacturing plugin's shared ERP connector file, `shared/erp-connectors.md`, settles this. M3 signals an empty result with an error, so when a list call such as `MWS411MI_LstDelLnByOrd` returns "Record does not exist", the meaning is none found. Skills are told to report that result as empty. They must not label it a failed check, and they must not turn it into a zero, in line with the plugin's `absent-is-not-zero.md`. Every other error from M3 counts as a failed check, and the skill reports it together with the name of the call that failed.